Screenshots, charts and similar pictures are part of what certain Model Context Protocol (MCP) tools send back. Under the older MCP connector headers `mcp-client-2026-09-15` and `mcp-client-2025-11-20`, a Messages API request gets none of them. Getting them to Claude and into the response requires `mcp-client-2026-11-21` in the `anthropic-beta` HTTP header, with no other MCP beta name beside it. The feature is in beta, and the API can still omit an image; it always does so on Claude Mythos Preview and on Claude 4.7 or earlier models. Text inside an image can try to steer Claude, so connect trusted servers only.